**Q: Claude Messages API, computer toolset: which action captures the screen?**

That is the `screenshot` action, which takes a screenshot of the screen. In the Claude Messages API it appears as a `ComputerScreenshotToolUseBlock`, one of the `tool_use` block variants for the computer toolset. Two fields identify it: `name` is `"screenshot"` and `toolset_name` is `"computer"`. The block also has `type: "tool_use"`, a string `id`, a `caller` that records which party invoked the call (the model directly, or a server tool on its behalf), and an `input` of type `ComputerScreenshotInput`. Capturing only a rectangular region is a separate action, named `zoom`.